A partial tile in the Access Transparency transparency log (beta) is the not-yet-full form of a tile, addressed in the Compliance API with the suffix `.p/{width}`. After the tile fills, a request for that earlier partial form can return `404` even though the full tile exists. The client is responsible for falling back from the partial tile to the full one, as C2SP tlog-tiles specifies. Standard clients already do this.